Two people at a robotics firm want different things from Claude Code on Amazon Bedrock. Nadia cares about how long responses take while she debugs, and Owen cares more about the bill. Amazon Bedrock service tiers address both concerns, since they trade off cost against latency.

Claude Code picks a tier from `ANTHROPIC_BEDROCK_SERVICE_TIER`, which accepts `default`, `flex`, or `priority`. In Bash or Zsh:

```bash
export ANTHROPIC_BEDROCK_SERVICE_TIER=priority
```

In PowerShell:

```powershell
$env:ANTHROPIC_BEDROCK_SERVICE_TIER = "priority"
```

Tier availability varies by model and region, so each of them should confirm that the tier they want exists for their model and region. The variable applies to Invoke API requests, except model access checks. It has no effect on requests to Bedrock's Mantle endpoint or through a Claude apps gateway.